A team that already runs stateless services backed by Postgres can apply its usual deployment pattern to the Claude apps gateway, because the gateway is a single stateless Linux binary that uses Postgres for coordination. Where it runs is constrained by what it talks to. It needs a location on the internal network that developers can reach over HTTPS and from which it can contact the identity provider (IdP) that signs users in. Operators should protect it as they would any service with a production credential.